**Nobody ever switched Claude on for this specific Slack channel, so why does the Claude Tag API insist it's on when I try to remove the channel?**

An inherited setting counts too. The Claude Tag API (beta, Claude Enterprise organizations only) refuses to remove a channel when either its own setting or an inherited one turns Claude on. You get `400` with `slack_channel_enabled`:

```text
id: Claude is on in this channel; set `enabled` to false on the channel and then remove it
```

Do it in two steps. Set `enabled` to false on the channel itself, and then send the removal again. The one exception is an organization under a restricted compliance configuration, such as zero data retention, which can remove a channel while Claude is on in it.